**Q: If the employment-legal plugin stamps a work-product header on my investigation file, the file is privileged. Correct?**

No. The internal-investigation skill in Anthropic's claude-for-legal repository puts it directly: "Marking does not create privilege." The work-product header, which opens every file, log, memo and summary the skill produces, reflects the intended protection and is important to include. It does not establish privilege on its own.

According to the skill, whether a given output is actually privileged depends on three things: whether the investigation is attorney-directed, the purpose for which the documents are created, and how they are subsequently used or disclosed. Where there is any doubt, the skill says the attorney should resolve it before investigation files are created.